Three people at a travel agency ask about Zoom Contact Center on the same day. One wants a video widget on the booking site, one is adding the SDK to an iPhone app, and one needs to work with call queues programmatically.

The `build-zoom-contact-center-app` skill in the partner-built Zoom plugin (anthropics/knowledge-work-plugins repository) has a routing guardrail that handles each request differently:

- Embedding chat or video widgets on a website routes to the platform skill `web/SKILL.md`.
- Integrating native Android or iOS SDK binaries routes to `android/SKILL.md` or `ios/SKILL.md`.
- Needing Contact Center call-control or queue APIs means chaining with the `rest-api` skill, at `../rest-api/SKILL.md`.

The booking-site request therefore goes to the web skill and the iPhone request to the iOS skill, while the queue request brings in `rest-api`.